# How to send Anthropic Python SDK traffic to a test server through a proxy

Suppose a staging environment runs its own server at `my.test.server.example.com:8083`, and outbound traffic must pass through a proxy. The Anthropic Python SDK handles this with two constructor arguments.

**1. Point the client at the server.** Pass `base_url` to `Anthropic`, or leave it out and set the `ANTHROPIC_BASE_URL` environment variable.

**2. Build the HTTP client.** The SDK makes its requests with `httpx2`, a fork of `httpx` with a compatible API. Proxies and transports are configured on an `httpx2` client, which goes into the `http_client` argument.

```python
from anthropic import Anthropic, DefaultHttpxClient

client = Anthropic(
    base_url="http://my.test.server.example.com:8083",
    http_client=DefaultHttpxClient(
        proxy="http://my.test.proxy.example.com",
    ),
)
```

**3. Use the SDK's own client classes.** `DefaultHttpxClient` preserves the SDK's default configuration, including timeouts and connection limits, so prefer it to a raw `httpx2.Client`. In async code, choose `DefaultAsyncHttpxClient` over `httpx2.AsyncClient` for the same reason.

**4. Override per request where needed.** When only some requests need a different HTTP setup, `with_options()` customizes the client on a per-request basis:

```python
client.with_options(http_client=DefaultHttpxClient(...))
```

Two limits apply along the way. A client built from the separate `httpx` package is rejected with a `TypeError`, because `http_client` accepts only `httpx2` clients. And giving `DefaultHttpxClient` both `proxy` and `transport` does not combine them: the proxy carries the requests, and the transport goes unused.